**`rollforward` / Orchestrator**

`rollforward` / Orchestrator is the middle tier of the three-tier isolation in the Month-End Closer managed-agent template, from Anthropic's anthropics/financial-services repository. It does not touch untrusted documents, meaning the supporting invoices and vendor statements. Four tools are available to it: `Read`, `Grep`, `Glob` and `Agent`. It also has the internal-gl connector, which is read-only. Neither of the other two tiers, `ledger-reader` and `poster`, has a connector.